From a phone or browser connected to Claude Code through Remote Control, commands that answer in text are usable. Six of them aren't tied to where the session runs: `/compact`, `/clear`, `/context`, `/usage`, `/usage-credits`, and `/recap`. The remaining two, `/reload-plugins` and `/exit`, respond from the mobile app or the web only if the underlying session is running in an interactive terminal.